**I created my Claude account with Apple, so I should be able to use Sign in with Apple on my Mac too. Why can't I find the button in Claude Duet for Mac?**

The button isn't there because Sign in with Apple isn't available in the Mac app. Look up the email address shown in your Claude account settings and sign in to Claude Duet for Mac with that address. You click "Sign in" in the email you receive and type the six-digit code from the page that opens.

Email is also the fallback for a different problem: if Google blocks sign-in with a work account, sign in with your email instead.